**Threat identification from alerts with Claude**

Analyzing the alerts in a customer's environment to identify threats is the job Claude performs in a product called Elastic Attack Discovery. The company behind it runs search, observability and security on one unified platform built on Elasticsearch, and claims in its Powered by Claude entry on claude.com that over half of the Fortune 500 depend on its solutions. That company is Elastic, which the entry calls "the Search AI company."